Giving a Workspace a new name, color and set of tags from a shell takes one curl command against `api.anthropic.com`. Two environment variables supply the specifics: `$WORKSPACE_ID` picks the Workspace and `$ANTHROPIC_API_KEY` authenticates the call.

```bash
curl https://api.anthropic.com/v1/organizations/workspaces/$WORKSPACE_ID \
    -H 'Content-Type: application/json' \
    -H 'anthropic-version: 2026-10-21' \
    -H "Authorization: Bearer $ANTHROPIC_API_KEY" \
    -d '{"display_color": "#6C5BB9", "name": "Workspace Name", "tags": {"env": "prod", "team": "platform"}}'
```

The command invokes the Claude API's Update Workspace endpoint, which responds with a `Workspace` object.